**Q: How can my TypeScript Agent SDK app tell that a user hit a limit that needs credits, as opposed to a weekly limit on one model?**

Read the rate-limit and usage fields. Version 0.3.181 of the Claude Agent SDK for TypeScript added three fields to `SDKRateLimitInfo` for detecting credits-required rate limits: `errorCode`, `canUserPurchaseCredits` and `hasChargeableSavedPaymentMethod`.

Per-model weekly limits were covered in version 0.3.191, which made two additions. `SDKRateLimitInfo.rateLimitType` gained the value `seven_day_overage_included` for per-model weekly usage limits. The usage response gained a `model_scoped` array that describes per-model weekly limit windows, with their utilization and reset times. To show a user how much of a model's weekly window is used and when it resets, read `model_scoped`.